Finding a vehicle's status at Carvana can mean running its VIN through the company's data warehouse, which shows where the vehicle sits in the process and what state it is in. Claude Tag performs that lookup in production for one team that had earlier passed on Carvana's homegrown Slack bots. Its doubts then were about how long the bots would be supported and whether yet another migration would come soon. Anthropic's case study identifies that group as Carvana's wholesale platform team.